**Q: I want two Claude Code sessions going on the same repo, one on a new feature and one on a bug. Won't they trample each other's files?**

Give each session its own git worktree and their changes won't collide. A worktree is a separate working directory that has its own files and its own branch, while still sharing the repository history and remote with your main checkout. When a Claude Code session runs inside one, it edits a separate copy of the files. Your feature session works in one directory, your bug-fix session works in another, and both belong to the same repository with the same history and remote behind them.